For a year an enterprise architect has tried to get a legacy overhaul started. The teams involved will not commit, and nobody trusts the cost estimate.

Anthropic's September 2026 code modernization guide says the main challenge in starting these projects is usually building consensus and commitment among the teams that own the system and those that depend on it. Tools like Claude Code have shortened timelines, but budgets remain hard to estimate, which leads to inertia. The guide's remedy is to build the business case and set the project's goals, often at the leadership level. Doing so also anchors the tradeoffs in the certificate (the conditions a change must meet to count as correct) and the promotion policy (how certified changes reach production). When stakeholders disagree over how much risk a change can carry, the risk of not modernizing is the counterweight.